Install day is next week at an elevator maintenance company, and the engineer who will link Claude to the in-house service-log tools wants a list of what to prepare. For a Claude Enterprise MCP tunnel deployed with Helm, the work starts with a `values.yaml` file. It identifies the tunnel by ID and domain and lists the routes, each a name paired with an MCP server's internal URL. Forward proxy values are added only if the network has a forward proxy. The connect token, which an Owner creates in claude.ai, goes into a Kubernetes Secret.

```yaml
tunnel:
  id: tnl_01...
  domain: abc123.tunnel.anthropic.com
  connectTokenSecret: tunnel-connect
certificates:
  setupTokenSecret: tunnel-setup
gateway:
  config:
    routes:
      docs: http://docs-mcp.example.corp:8080
```

No token appears in this file. The values `tunnel-connect` and `tunnel-setup` are the names of the Secrets that hold the connect token and the setup token.